After a commit changes how Claude should behave in several Slack channels, something has to carry that change to the live channels. The job looks channels up by their Slack IDs, sets up the missing ones, and checks what each one stores against the file. It then writes the differences and clears anything undeclared, with special handling for the reply mode (how Claude participates) and for restricted runner pools (environments limited to some members). This is the version-control sync of the beta Claude Tag API, open only to Claude Enterprise organizations. Review the changes first, because sessions in progress can end and Claude can start answering in new places.